**Q: I can't trace which sales came from my campaign. Couldn't Claude just make a reasonable guess and give me a return figure anyway? A rough number seems better than nothing.**

The growth-pulse skill in Anthropic's small-business plugin tells Claude not to do that. Its gotchas file calls this inventing attribution, attribution being the linking of revenue to the campaign that produced it. When a campaign's revenue can't be traced, assigning it on a guess yields a return figure that looks authoritative but is fiction.

The file's bad example is "Paid social return: 3.4x", derived by assuming that every new customer that month came from paid social. The danger it names is practical: budgets move on these numbers, so an owner could shift real money based on a figure with no traced revenue behind it.